**Q: `requestMediaDevices` comes back empty for mic, camera and speaker in the Zoom Probe SDK. Could the operating system or a company browser policy be responsible?**

Either could be, and both appear in the Probe SDK troubleshooting guide that ships with the Zoom plugin in Anthropic's knowledge-work-plugins repository. For the case where `requestMediaDevices` returns empty sets for mic, camera or speaker, the guide says to check that OS-level privacy settings allow the browser to access devices. It also says to check that browser enterprise policies are not blocking media device enumeration, which is the browser's listing of available media devices.